**Q: Do I have to give the LSEG plugin's `/macro-rates` both a country and a timeframe? I assumed both were mandatory.**

Only the country is required. In the LSEG Financial Analytics Plugin, the argument hint for `/macro-rates` is:

```
<country e.g. US> [timeframe e.g. 5Y]
```

Example countries are US, DE, GB, JP and CH. The timeframe sets the span of the historical series, and it is optional. The 5Y in the hint is just an example, because the default when you give nothing is 3Y. You can also name specific indicators that interest you, and that input is optional too. A call with both arguments looks like this:

```
/macro-rates US 5Y
```